**Briefing: Microsoft Clarity Skills - Automations.app**

Microsoft Clarity Skills - Automations.app is a plugin in the Claude marketplace. Automations.app made it, and the marketplace files it under two categories, Product and Websites. The plugin bundles 14 Agent Skills, which its listing calls practical, for working with website behavior data from Microsoft Clarity.

**Developer tier.** The plugin carries the Verified tier. In the Claude marketplace, a Verified plugin comes from a developer whose identity Anthropic has verified, and here that developer is Automations.app.

**Scope.** The listing names these topics for the 14 skills:

- aggregate click and scroll heatmaps
- session-review planning
- segmentation
- rage and dead clicks
- mobile UX
- accessibility
- privacy
- CRO (conversion optimization)
- GA4 comparison
- funnel diagnosis
- experiments
- reporting

**One included skill.** The skill named `clarity-audit-brief` deals with the planning of an audit. According to its description, it does three things: it scopes a Clarity website behavior audit, it defines the evidence and the success metrics, and it produces a focused evidence collection plan. A team that wants to examine how visitors behave on its site would come away with a defined scope, defined measures of success and a plan for the evidence to gather.